**A filled-in `anthropic.SearchResultBlockParam`**

`anthropic.SearchResultBlockParam` describes one retrieved passage for the Claude API's `search_result` block in the Anthropic Go SDK. The literal below sets four fields for a page about authentication. `Source` holds the page's URL, `Title` holds the word "Authentication", `Content` holds one sentence of retrieved text, and `Citations` has `Enabled` set to true.

```go
anthropic.SearchResultBlockParam{
    Source:    "https://docs.example.com/auth",
    Title:     "Authentication",
    Content:   []anthropic.TextBlockParam{{Text: "Send the API key in the Authorization header."}},
    Citations: anthropic.CitationsConfigParam{Enabled: anthropic.Bool(true)},
}
```